**Q: I lead several engineering managers, and each one writes reviews differently, which makes calibration messy. One of them tuned a review skill in Claude Cowork. Can the others use it?**

They can, if that manager shares it. A customized `/performance-review` skill in Claude Cowork, which starts from the Human Resources plugin, carries the career framework, the evidence sources and the tone that the manager built into it. Once it is shared with teammates, every manager in the org drafts reviews against the same ladder. That helps with the problem you describe, because calibration then compares like with like across your managers' reports.